Code that assumes every Claude API response contains text can fail near the end of a long tool-using conversation. Accumulated tool definitions, messages and tool results may leave so little room that Claude runs out of space while it is still in its thinking block. The output stops there, and no text response follows for that turn. The cause is truncation at the context window limit, which is 1M or 200k tokens depending on the model; Claude Haiku 4.5, for instance, has 200k.